Two OAuth apps exist for a fishing-forecast service: one for experiments on a test server and one used by the live server. The developer is unsure which to open in the Claude Console when checking account creation on claude.ai.

The live server's app is the right one. Sign-up from your connector, part of the Signing in with Claude beta, shows a **Continue with Claude** dialog box to people adding a connector. The work goes in this order: set the feature up, check the result on the test server, and then deploy the changes to the authorization server that the listing uses. The claude.ai test and Anthropic's review both involve the app that the live server uses, and the test app plays no part in them. The test-server run still matters later, because the claude.ai test should show the same pages.